**(case, rep): the unit of resume**

The pair (case, rep) identifies one repetition of one eval case, and it is the level at which resume is idempotent for the runner in `/claude-api hillclimb`, the loop for tuning Claude-powered apps against a fixed eval. Idempotent here means that launching the identical command again is safe: the runner continues from the point where it stopped. This is the remedy in two situations, a runner halted at its time limit and a results file with fewer rows than expected.